A packager for a small software archive reads that a program's authors named a trusted person to decide which future editions of their license may be used. That person has publicly accepted one. The packager worries the permission might later be withdrawn.

The GNU General Public License version 3 (GPLv3) calls such a decision-maker a proxy. Section 14 says that if the program specifies that a proxy can decide which future versions of the license can be used, "that proxy's public statement of acceptance of a version permanently authorizes you to choose that version for the Program." Two conditions matter: the program itself must specify the proxy arrangement, and the acceptance must be a public statement. Anthropic's anthropics/skills GitHub repository carries this text in THIRD_PARTY_NOTICES.md, where GPLv3 is reproduced for FFmpeg 7.0.2.